**I assumed Zoom's meeting `type` values just run 1 through 4, with 4 for a recurring series. Is that right?**

No. The rest-api skill in the Zoom plugin, a partner-built Claude plugin in anthropics/knowledge-work-plugins, lists four values, and the last one is `8`, not `4`. Value `1` is Instant, a meeting that starts immediately with no fixed time. Value `2` is Scheduled, with a fixed date and time. Value `3` is Recurring with no fixed time, which the plugin describes as PMI meetings. Value `8` is Recurring with a fixed time, described as a series with a schedule. A recurring series on a set schedule therefore takes `"type": 8`.